`o1158394.ingest.us.sentry.io` handles crash and error reporting for the Claude for M365 Office add-in. It is marked optional on both network allowlists: the Anthropic API (1P) list, used with Claude accounts, and the third-party platform (3P) list, used with Microsoft Entra ID and an LLM gateway, Amazon Bedrock, Vertex AI, or Microsoft Foundry. Blocking this domain degrades diagnostics only.